"Link to revenue" is the second cost-of-revenue instruction in Step 3 of Task 2 (Financial Modeling) in Anthropic's initiating-coverage skill. It has Claude do three things: calculate COGS (cost of goods sold) as a % of revenue, model gross margin by year, and link to the Assumptions tab. It follows the instruction to break COGS into its components. The skill lives in the equity-research plugin of the `anthropics/financial-services` GitHub repository.